**Where the `:content` symbol goes when tracing Claude API calls in Ruby**

To put an Anthropic Ruby SDK client's OpenTelemetry traces in the `:content` mode, write the value as a symbol and nest it under trace settings. Starting from the client constructor, the path runs through the `open_telemetry` option, then its `traces` hash, and ends at the `content_mode` key. Other keys, such as `tracer_provider`, stay one level up, beside `traces`.

```ruby
client = Anthropic::Client.new(
  open_telemetry: {
    tracer_provider: OpenTelemetry.tracer_provider,
    traces: {content_mode: :content}
  }
)
```